Backers' pledge data for a crowdfunding dashboard gets cleaned by a script that Claude writes and runs. When the campaign owner returns a week later with a follow-up question, the app repeats the whole cleanup, on the assumption that the earlier files are gone.

A container created by the Claude API's code execution tool outlives its first request. It persists for 30 days, and later requests can reuse it along with its files. The app extracts `container.id` from a response, stores it, and passes it as `container`, shown here in the Python SDK:

```python
tools = [{"type": "code_execution_20260120", "name": "code_execution"}]
container_id = response.container.id

response = client.messages.create(
    model="claude-opus-5-6", max_tokens=16000, messages=messages,
    tools=tools, container=container_id,
)
```

A later response may carry no `container`, so the app keeps the last ID it received. A campaign that runs longer than 30 days should not count on the original container remaining available.